Quick entry is a feature of Claude Desktop on Mac that gives instant access to Claude from any app on the computer. With it, a user can start chats, capture screenshots, share application windows and dictate messages by voice, all without navigating away from the current task. It runs on macOS 12 or later, and its voice dictation needs macOS 14 or later. Windows users can use Claude Desktop, but without quick entry.